Reviewing a pull request for a subtitle-generation tool, a developer finds `anthropic_beta_skill` and an `anthropic_models` lookup in a Terraform module. The module will be used on Claude Platform on AWS now and on Claude Models on Google Cloud (Anthropic managed) next quarter, and she wonders whether these less familiar names tie it to one cloud. They don't. Beyond the core agent and workspace resources, the Anthropic Terraform provider accepts five more types on both platforms:

* `anthropic_beta_skill`
* `anthropic_beta_telemetry_destination`
* `anthropic_beta_workspace`
* `anthropic_compliance_settings`
* the `anthropic_models` data source

The three with `beta_` in the name call a beta API. Both types in the pull request are on this shared list, so neither needs replacing when the module moves to the second cloud.